**A tool runner raises a parsing error and skips its tools**

With an output format set, the tool runner in the Claude Python SDK can raise `pydantic.ValidationError`, and its TypeScript counterpart `AnthropicError`, which is the same error that `client.messages.parse()` gives. The runner also leaves unexecuted, apart from some exceptions, whichever tool calls remain in the response. These are the runner's reactions to structured output that missed its schema, reported on models later than Claude 5.5 as `schema_enforcement_failed`.